**Q: I run R&D IT and have to plan a deployment. What will Anthropic's Claude Science guide give me, and can I plan around its roadmap items?**

Anthropic's Claude Science product guide covers two things. It first explains which Claude surface, meaning which product in the Claude family, to reach for when. It then goes deep on deploying Claude Science, Anthropic's beta application for life science, inside a research organization, with customer examples and a rollout roadmap. Treat Anthropic's own roadmap items with caution, though. The guide states that items highlighted as being on Anthropic's roadmap "are subject to change and do not represent a commitment," so a deployment plan should not count them as promised features.